**Where does Anthropic keep the memory tool's files?**

*I assumed that enabling the memory tool on the Claude API means Anthropic hosts a folder for me. How do I get at it?*

There is no hosted folder to reach, because the memory tool is client-side. Claude does nothing more than request file operations on memory, such as viewing a file, and your application is the one that runs them. Where the data goes and how it is stored are your decisions, made through your own infrastructure. The memory lives entirely inside your application. To inspect what Claude has saved, look in whatever storage your handler (the code that executes Claude's memory requests) writes to. This is how the tool works on Claude 4 and later models.